The appendix to the GNU General Public License v3.0, "How to Apply These Terms to Your New Programs", includes advice about employers and schools. A developer applying the license should get their employer (if they work as a programmer) or their school, if any, to sign a "copyright disclaimer" for the program, if necessary. It points to https://www.gnu.org/licenses/ for more information. THIRD_PARTY_NOTICES.md in anthropics/skills reproduces the passage.